Every night, a release manager's job runs a custom Claude Code command with `claude -p` to draft notes. The command builds its prompt by running a shell command first. One night that shell step failed, yet the job showed green, because the process had exited with status 0.

Claude Code 2.1.346 changed this. When `claude -p` runs with text or JSON output and a skill or custom command can't build its prompt, it now exits with status 1 instead of 0. A failing shell command is one such case.

After updating to 2.1.346, the manager's job sees a status of 1 on a night like that one. Any script of his that expected 0 in this situation will now receive 1 and should be adjusted.